**Q: I help run a small open-source project with no budget at all. A friend said Anthropic will scan projects like ours for security holes for free if we sign up. Is that true?**

Your friend is describing OSS Scanner, and it is free. Anthropic announced its launch in an article dated October 8, 2026, describing it as an opt-in vulnerability scanner for the open-source ecosystem. Opt-in means that a project has to join to be covered. Anthropic said that projects that join will receive thorough, periodic security scans by its strongest models at no cost. The service is informed by Anthropic's experience using Claude to find vulnerabilities during Project Glasswing.